**When two updates target the same Claude Tag Bundle**

Suppose one request sets a Claude Tag Bundle's Plugins to a list with a newly added Plugin, and another request afterwards sends a list without it. The Bundle ends up with the second list, and the newly added Plugin is gone. The later of two updates wins, which is the rule of the Claude API's beta Update Bundle Plugins method, where `plugin_ids` stands for the complete list.